A coworking network uses one OAuth authorization server for a dozen independently run locations, each configured as a separate tenant. One location asks to connect its room-booking agents this week.

The agents belong to a self-hosted Claude Managed Agents deployment and would send workload authorization grants, which are signed JWTs traded for access tokens. The answer for now is no. Grants must not be accepted when the authorization server serves several tenants, or when the MCP server that hosts the tools does.

The same rule covers an authorization server that can't make one of the required checks, such as `typ`, `agent_id`, or `resource`. Keycloak is the one exception to that part, through its own setup guide.

In either situation, the first step belongs to the deployment's operator, who asks their Anthropic account team before the network enables anything.